Video to Text is a plugin in the Claude marketplace, made by Pagespool. It transcribes a video to text and returns a clean, readable transcript that includes times and speakers. The transcript can be delivered in the chat or as a file. The user supplies the video by attaching it or by linking to the file, and subtitles are also available when the user asks for them.